**When `TaskCompleted` fires**

The `TaskCompleted` hook event in Claude Code has two triggers. The first is explicit: any agent marks a task as completed by calling the `TaskUpdate` tool. The second involves no such call: a teammate in an agent team reaches the end of its turn while it has tasks in progress. A handler registered on `TaskCompleted` runs in both situations.